A trial run of the eval belongs to Step 0 of `/claude-api hillclimb`, before the loop of changing and re-measuring a Claude-powered app gets under way. One execution is enough, and it serves two purposes: confirming that the eval works, and revealing the shape of its output. The run can be skipped when a recent results file is at hand, since that file can be worked from instead.